Claude Opus 4.7 marks the dividing line for token-to-word estimates, because the current tokenizer arrived with it. On that tokenizer, 1M tokens corresponds to roughly 555k words or 2.5M Unicode characters. Models older than Claude Opus 4.7 fit more text into the same count, about 750k words per 1M tokens. A further rule of thumb puts 200k tokens at roughly 150k words.